Giving an agent GitHub's MCP tools in Claude Managed Agents (beta) is a job split across two Ruby calls. At agent creation, the code says where the server is and adds its toolset. At session creation, it supplies the credentials, which live in a vault and never in the agent's server declaration. The address goes in `mcp_servers:`, the toolset is a `tools` entry of type `mcp_toolset`, and the vault goes in `vault_ids:`.

```ruby
agent = client.beta.agents.create(
  name: "Repo Helper",
  model: :"claude-opus-5-6",
  mcp_servers: [
    {type: "url", name: "github", url: "https://api.githubcopilot.com/mcp/"} # no auth here
  ],
  tools: [
    {type: "mcp_toolset", mcp_server_name: "github"}
  ]
)

session = client.beta.sessions.create(
  agent: {type: "agent", id: agent.id, version: agent.version},
  environment_id: environment.id,
  async_tools: {type: "enabled"},
  vault_ids: [vault.id]
)
```